**Decision guide: matching agent problems to the fixes used in Twilio's Feature Factory**

The Feature Factory is a pipeline of subagents that Twilio's Michael Carpenter built with Claude Code and eventually ran with no human in the loop. The pairings below draw on what he reported from that one project.

**The agent misdiagnoses a failure, skips a validation phase or uses the wrong tools.** Look at the prompt before adding infrastructure. Carpenter first wanted a queue runner, retry logic or orchestration, but the fix was a 40-line markdown file that named the tools to use, stated "do not skip live call phases," and set per-phase retry budgets.

**The agent stops making progress.** Detect the pattern. After surveying other autonomous coding systems and finding that nobody relied on fixed turn limits, Carpenter built three checks:

- Stall: the same tool is called three times with the same input.
- Oscillation: the agent shows alternating patterns.
- Idle: no files change.

**Budget defaults are infinite.** Carpenter replaced them with safety floors, the safeguard he added after stall detection.

**Runs need isolation.** Sandbox mode was his next addition.

**An agent hits its turn limit partway through.** Phase retry, added after sandbox mode, preserved the partial progress.

**The system works interactively and full autonomy looks tempting.** Carpenter warns against skipping from "this works interactively" to "let it run autonomously." His reasoning is that every intermediate stage teaches something about how the system fails, and the next stage is safe because of that knowledge.